Mei brought up a new Claude Code host whose polls never succeeded, and her alert on check-in age stayed silent. There was no number for it to compare against the threshold.

This follows from how the runner reports state. In a Claude Code self-hosted environment (public beta, Team and Enterprise plans), the runner is the process that executes cloud sessions on your hosts. Its `/healthz` fields `last_poll_at` and `last_poll_age_ms` hold `null` until a first poll succeeds. To cover polls that fail from the start, Mei needs a second alert on the Prometheus metric `claude_code_self_hosted_runner_poll_errors_total`, which counts poll failures by kind and is served at `GET /metrics`:

```
rate(claude_code_self_hosted_runner_poll_errors_total[5m]) > 0
```